The Video SDK JWT is the JSON Web Token that opens the flow for React Native video sessions described by the partner-built Zoom plugin for Claude. Two properties are stated for it: the token is short-lived, and the backend is the party that signs it. Later in the same flow, after initializing the SDK provider and listeners, the mobile app joins the session with a tokenized config. The plugin lives in Anthropic's knowledge-work-plugins repository.